Defining a tool (a function that Claude may request) and attaching it to a request involve two different types in the Anthropic Go SDK. The definition comes first, then the wrapping:

```go
toolParams := []anthropic.ToolParam{
	{
		Name:        "get_coordinates",
		Description: anthropic.String("Accepts a place as an address, then returns the latitude and longitude coordinates."),
		InputSchema: GetCoordinatesInputSchema,
	},
}
tools := make([]anthropic.ToolUnionParam, len(toolParams))
for i, toolParam := range toolParams {
	tools[i] = anthropic.ToolUnionParam{OfTool: &toolParam}
}
```

`GetCoordinatesInputSchema` is an `anthropic.ToolInputSchemaParam` defined by the application. The wrapped slice has the type `[]anthropic.ToolUnionParam`, which is what the `Tools` field of `anthropic.MessageNewParams` accepts for a Claude API call.